Nora leads QA on a scrum team using Claude Code and has three wishes: a check that a task is really finished when Claude stops, a review of work handed to helper agents, and current sprint priorities attached to every request.

Three hooks, commands that run automatically on session events, match those wishes, according to Anthropic's December 11, 2025 hooks article. Stop fires when Claude finishes responding and is used to verify task completion, run tests or generate summaries. SubagentStop fires when a subagent completes and is used to validate the subagent's output or trigger follow-up actions. UserPromptSubmit fires when the user submits a prompt and is used to inject sprint context, validate requests or add dynamic context. Nora configures Stop for completion checks, SubagentStop for subagent reviews, and UserPromptSubmit to append the sprint priorities.